Validation of a customer-managed encryption key (CMEK) for an Anthropic Workspace works in one of two ways, as the Anthropic Terraform provider's documentation describes it. Outside Claude Platform on AWS, the required key configuration in the CMEK integration guide carries a separate value for validation. Claude Platform on AWS has no such value and checks the organization's own key at attach time against the Workspace's encryption compartment identifier. A key policy that uses the compartment condition must therefore contain that identifier beforehand. Terraform exposes it as `compartment_id` on `anthropic_beta_workspace`.